**Laptop experiment, nothing production-bound. Which Docker Compose install of MCP tunnels should I pick, and how many containers am I signing up for?**

Pick the "Without programmatic access" install. MCP tunnels on Claude Platform are in research preview, and this manual path is meant for two situations: local development and testing, and any tunnel where **Set up programmatic access** wasn't turned on.

Its `docker-compose.yaml` defines two services, `cloudflared` and `mcp-proxy`. A third appears only if you append the sample MCP server, `hello-mcp`. There is no `setup` service, so the work that component would do falls to you: copy the tunnel token from the Claude Console, generate a CA and server certificate with `openssl`, and register the CA in the Console.